Commuters ask a transit chatbot about today's rail disruptions, and the developer has been pasting headlines into the prompt by hand each morning.

The web search tool of the Claude Messages API replaces that chore. A `/v1/messages` request with `web_search` gets real-time search results back in the API response. A companion tool, `web_fetch`, returns the content of web pages.

The two differ in eligibility for Anthropic's data arrangements. Web search is eligible for zero data retention (ZDR, both Legacy and the beta EFS ZDR) and for HIPAA readiness. Web fetch is eligible for ZDR only.

Versions matter too. From `web_search_20260209` onward, search loses ZDR and HIPAA eligibility by default, and from `web_fetch_20260209` onward, fetch loses ZDR eligibility. Both use dynamic filtering, which relies on code execution. Setting `"allowed_callers": ["direct"]` on the tool turns it off and restores that tool's eligibility.